`agent_toolset_20260401` is the `type` of the built-in toolset entry in a Claude Managed Agents (beta) agent's `tools` array, and it can share that array with `type: "custom"` entries. Its `default_config` here enables the toolset under the `auto` permission policy, where a call can pause for your approval. Its `configs` list switches `web_fetch` and `web_search` off by name; those two are enabled only when the job needs the web. The example uses the Anthropic TypeScript SDK.

```typescript
const agent = await client.beta.agents.create({
  name: "Code Reviewer",
  model: "claude-opus-5-6",
  tools: [
    {
      type: "agent_toolset_20260401",
      default_config: { enabled: true, permission_policy: { type: "auto" } },
      configs: [
        { name: "web_fetch", enabled: false },
        { name: "web_search", enabled: false },
      ],
    },
    {
      type: "custom",
      name: "run_tests",
      description: "Run the test suite",
      input_schema: {
        type: "object",
        properties: {
          test_path: { type: "string", description: "Path to test file" },
        },
        required: ["test_path"],
      },
      permission_policy: { type: "auto" },
    },
  ],
});
```